**The `type` accessor across Claude API SDKs**

`type` on an SDK error exposes the API's `error.type` value, such as `overloaded_error`. The name varies by language: `Type` in C#, `Type()` in Go, `type()` in Java, `getType()` in PHP and `error_type()` in Rust. It matters because the SDKs' error classes and status checks follow the HTTP status and error code, not `error.type`. A 503 carrying `overloaded_error` is thus classed as a 5xx rather than a 529.

```python
try:
    ...  # Claude API call
except anthropic.APIStatusError as e:
    print(e.type)
```